**A reusable helper for fetching plugin archives**

*Could someone sketch a Python function that takes two IDs and writes the zip? Claude Enterprise Plugins API, official Anthropic SDK.*

Open the streaming download in a `with` block and let the response write to disk:

```python
client = anthropic.Anthropic()

def save_archive(plugin_id, version_id):
    with client.organization.plugins.versions.with_streaming_response.download(
        version_id,
        plugin_id=plugin_id,
    ) as response:
        response.stream_to_file(f"{plugin_id}_{version_id}.zip")
```

The version ID is the positional argument and must be an actual ID, not `latest`. The Enterprise Admin API key needs `read:plugins`. Add one more step after the helper returns: confirm that the zip opens. An incomplete download can still have the status `200`, and the response doesn't state the archive's size, so you have no expected length to compare against.